**I figured the canvas-design skill only needs one line about quality in the design philosophy, since repeating it would be padding. Isn't that so?**

No. The canvas-design skill in anthropics/skills has a guideline titled "Emphasize craftsmanship REPEATEDLY." The design philosophy, which Claude writes before making the artwork, must stress multiple times that the final work should appear as though it took countless hours to create, was labored over with care, and comes from someone at the absolute top of their field. The skill calls this framing essential and tells Claude to repeat phrases like "meticulously crafted," "the product of deep expertise," "painstaking attention," and "master-level execution."